# How Claude Code signs you in

Claude Code accepts several authentication methods, and the right one depends on how you are set up. An individual can log in with a claude.ai account. A team can choose among Claude for Teams or Enterprise, the Claude Console, and a cloud provider such as Amazon Bedrock, Google Cloud's Agent Platform, or Microsoft Foundry.

The claude.ai route serves two groups. Subscribers to Claude Pro, Max, or Ultra use their own claude.ai account. Members of Claude for Teams or Enterprise also use a claude.ai account, specifically the one that their team admin invited them to.

## The first launch

Once Claude Code is installed, you start it from the terminal:

```bash
claude
```

On this first launch, a browser window opens so that you can log in. After the login finishes, the terminal prints `Login successful` and asks you to press `Enter` before continuing.

## When the prompt can be skipped

The browser login is the normal first-launch behavior, but Claude Code can skip the login prompt in cases such as these two:

1. **An approved API key.** The `ANTHROPIC_API_KEY` environment variable is set, and you approve the key when Claude Code asks whether it should be used. Both parts belong to this case: the variable and your approval.
2. **A sign-in that already happened.** You ran `claude auth login` in your shell ahead of your first session, or you rebuilt a dev container whose credentials are kept in a volume.

An earlier sign-in does not guarantee the skip. The prompt can still appear if that sign-in expired and can't be refreshed, if a setting restricts the organization or the login method, or if Claude Code is older than v2.1.290.